`display_name`, `secret_name` and `allowed_hosts`, fields used with vaults and their credentials in Claude Managed Agents (beta), are spelled differently across SDKs. Java and PHP write `displayName`, `secretName` and `allowedHosts`, while C# and Go write `DisplayName`, `SecretName` and `AllowedHosts`. The field `mcp_server_url`, which keys MCP credentials, has a distinct form in each of those four languages: `mcpServerUrl` in Java, `mcpServerURL` in PHP, `McpServerUrl` in C#, and `MCPServerURL` in Go.